No manual header handling is required to use memory stores, the public beta of persistent text storage in Claude Managed Agents, from the Python SDK. The required beta header, `agent-memory-2026-07-22`, is added automatically, and `managed-agents-2026-04-01` should not be added alongside it, because both together produce a 400. The automatic behavior covers all calls under `client.beta.memory_stores`. When that namespace is absent from a client, the SDK should be upgraded to its latest release.